# How to connect Claude Desktop 3P to Google Cloud in the Enterprise Admin Console

The Enterprise Admin Console, hosted by Anthropic, offers two Google providers for Claude Desktop 3P, each with two recommended ways to authenticate. Go to **Organization settings > Desktop 3P > Connection**, choose the provider, set **Credential kind**, and click **Save changes**.

## Google Cloud's Agent Platform

1. If users have Google accounts, select **Interactive sign-in**. Enter **Google OAuth client ID** and **Google OAuth client secret** from a Desktop-app OAuth client of your own.
2. If users come from another identity provider, select **Workforce Identity**. Fill in **Workforce Identity audience** and **Workforce Identity IdP (OIDC)**.

## Claude Models on Google Cloud (Anthropic managed)

1. For Google sign-in inside the app, select **Interactive sign-in**. Devices need Claude Desktop 19.28495.1 or later. Supply **Google OAuth client ID** and **Google OAuth client secret** from your own Desktop-app OAuth client.
2. For the gcloud CLI, select **Cloud vendor profile** and leave **GCP credentials file path** empty. Each user's gcloud sign-in is then used.

## Other credential kinds

What else is offered depends on the provider. **Cloud vendor profile** generally means a Google Cloud credentials file or AWS profile that you deploy to every device. **Helper script** gets a credential from a tool on the device: the console saves the script's path rather than the script, which runs under the user's operating-system account. **Identity provider sign-in (OIDC)** serves setups such as Amazon Bedrock behind an authenticating proxy.

## Where tokens go

Tokens from provider sign-ins are stored only on the user's device. If you allow SSH hosts, Claude Desktop can pass them the token in use.